**Does `max_tokens` cover only the visible answer on Claude Sonnet 5.6? I sized it for the reply and assumed reasoning was counted separately.**

It covers both. On Claude Sonnet 5.6, thinking counts toward `max_tokens`, so a limit sized only for the reply leaves too little room. The field is named `maxTokens` in the Java and PHP SDKs and `MaxTokens` in C# and Go.

The model can reach the limit before it writes an answer, and this is especially likely when the effort level (`output_config.effort`, which governs how many tokens Claude spends) is `max`. There are two fixes: lower the effort level, or raise the limit, which can go up to 128,000 tokens. When you set a large limit, stream the response.